**An interrupted MCP call with an unknown outcome**

When a tool call has been sent and then gets cut off, it is unclear whether the action took place. Claude Code's release of November 16, 2026, version 2.1.326, began informing Claude that the result was unknown in this situation, for calls passing through a cloud session's proxy. The improvement belonged to MCP tool errors and applied to cloud sessions.